**Telling Claude Code that a tool's work is still running**

Suppose a build tool on your Model Context Protocol (MCP) server takes minutes, and the `tools/call` request from Claude Code carries the tasks extension. Instead of the tool's output, put a task object directly in the JSON-RPC `result`. You can leave out the `content` array.

```json
{
  "resultType": "task",
  "taskId": "build-7f3a9c2e",
  "status": "working",
  "statusMessage": "Compiling, 40 of 212 files done",
  "createdAt": "2026-10-22T14:03:07Z",
  "lastUpdatedAt": "2026-10-22T14:03:07Z",
  "ttlMs": null,
  "pollIntervalMs": 10000
}
```

If Claude Code reads such a reply as an ordinary finished result, check the marker field: the object counts as a task only when `resultType` is `"task"`.